Who created a Claude chat, and when, can be read from a single event record. In an example event whose `type` is `claude_chat_created`, the `actor` object identifies the person:

```json
"actor": {
  "type": "user_actor",
  "email_address": "user@example.com",
  "user_id": "user_01TuVwXyZaBcDeFgH2JkLmN4",
  "ip_address": "192.0.2.34",
  "user_agent": "Mozilla/5.0..."
}
```

Beside it the example carries `id`, `created_at`, `organization_id`, `organization_uuid`, `claude_chat_id`, and `claude_project_id`. This is an `Activity` record. The Compliance API Activity Feed returns such records in the `data` array of a successful JSON response, next to `has_more`, `first_id`, and `last_id`.